Two leftover agent setups need cleaning up at a property-listing startup. One was an experiment that no run ever used. The other is outdated, yet several long runs that write apartment descriptions still point to it.

Claude Managed Agents calls these setups environments, and the runs are sessions. The Ruby SDK offers two ways to retire an environment under `client.beta.environments`, and they suit different cases. Archiving makes the environment read-only while existing sessions continue. Deleting works only if no sessions reference the environment.

```ruby
# Read-only afterwards; existing sessions continue
client.beta.environments.archive(environment.id)

# Only if no sessions reference it
client.beta.environments.delete(environment.id)
```

The outdated setup therefore gets `archive`, which lets the description-writing sessions carry on. The unused experiment meets the condition for `delete`, because nothing refers to it.